**Apache `.htaccess` headers for SharedArrayBuffer (Zoom plugin)**

Apache's `.htaccess` file is where the SharedArrayBuffer guide in the Zoom plugin puts its cross-origin isolation settings. The plugin is partner-built and lives in the anthropics/knowledge-work-plugins repository. Two `Header set` directives sit inside an `<IfModule mod_headers.c>` block. One sets Cross-Origin-Opener-Policy to `same-origin`, and the other sets Cross-Origin-Embedder-Policy to `require-corp`. SharedArrayBuffer, a web API for shared memory in JavaScript, requires this isolation.

```apache
<IfModule mod_headers.c>
    Header set Cross-Origin-Opener-Policy "same-origin"
    Header set Cross-Origin-Embedder-Policy "require-corp"
</IfModule>
```